Transcripts of Claude Managed Agents sessions persist until you delete them. The reason is that sessions are stateful resources, so deletion is a step that you take yourself. Managed Agents, available in beta on the Claude API and Claude Platform on AWS, is not eligible for zero data retention (ZDR). The exception to that ineligibility is self-hosted Managed Agents under Legacy ZDR.